**The architecture of `srt-proxy`**

Anthropic's Sandbox Runtime (srt), published in the GitHub repository anthropics/sandbox-runtime, can run its HTTP proxy as a standalone program. The command is `srt-proxy`, and `srt proxy` invokes it too. In this mode no sandboxed child process is launched. The workload lives somewhere else, in a VM, a container or another sandbox, and a program called the embedding host runs it and directs its traffic at the proxy.

A third process completes the arrangement. The decider, also run by the host, rules on each request that the proxy would forward. Policy sits entirely with the decider: `srt-proxy` has none, and a request leaves only once the decider has allowed it.

The host opens the connections between these parts before the proxy starts and passes them down as inherited file descriptors. Workload traffic arrives on `--listen-fd <fd>`, a listening socket that the host has bound. It may be a TCP socket, or a unix socket placed in a directory that only the host can reach. The link to the decider takes one of two shapes. `--decider-fd <fd>` is a single bidirectional socket, while `--decider-in <fd>` and `--decider-out <fd>` split the link into two pipes, the first running from decider to proxy and the second from proxy to decider.

The proxy's lifetime depends on the decider as well. Nothing on the listener is served until the decider's hello message has come in. Afterwards the proxy exits if the decider's stream ends or violates the protocol. Two other events also end it: a failure of the listener, and the end of the lifeline, a pipe that the host holds.